To get a result back from a pane, a Claude Code mod (a plugin extension built on `$` calls) can open it with a call that resolves only when the pane closes and delivers the `value` given to `$.ui.close`. Version 2.1.333 made this possible by adding `wait` to `$.ui.open`. For holding a single notification-bar line, swapping it out and taking it away, that release supplied three options named `place`, `key` and `priority` on `$.ui.toast`.